**Isn't Anthropic's EFS approval always organization-wide? Creating a new workspace with our bucket just got rejected.**

Not always. If Anthropic approved only specific workspaces, a new workspace isn't covered. An Admin API Create Workspace request with a customer-owned bucket under Enterprise Frontier Safeguards (EFS, in beta) can then return `grant_required`, and no workspace is created.

The next step depends on whether your organization has Legacy Zero Data Retention (ZDR). If it does, contact your Anthropic account team. If it doesn't, split the work into three parts:

1. Create the workspace without a bucket.
2. Ask your account team to have that workspace approved.
3. Attach your bucket to it.